"The new checkout won" is all that a junior analyst at a meal-kit company has written in his draft to the leadership team, and his manager asks what else belongs there. The statistical-analysis skill in Anthropic's Data Analyst plugin tells Claude to always report three things, because a difference can be statistically significant (unlikely to be due to chance) and still be practically meaningless. The first is the effect size, or how big the difference is; the skill's example is "Variant B improved conversion by 0.3 percentage points". The second is the confidence interval, the range of plausible true effects. The third is the business impact, meaning what the difference translates to in revenue, users or other business terms. The analyst's draft would therefore add the size of the lift, its plausible range, and its value in revenue or users.